The Claude apps gateway for Amazon Bedrock and Google Cloud is a self-hosted control plane for Claude Code. Anthropic introduced it on June 29, 2026, and said in the announcement that it was available at that time. Being self-hosted, the gateway runs on the organization's own infrastructure, where it handles login, policy, access and cost attribution for developers who use Claude Code.